**`resultType: "task"` and the `Task` shape**

`resultType: "task"` is a polymorphic-result discriminator, a field value that identifies which kind of result a response holds. It was introduced by the Model Context Protocol Tasks extension in SEP-2663 (created 2026-04-27).

```
resultType: "task"
```

The same proposal adds the `Task` shape, which carries a task status, any server-to-client requests that are in progress, and a final result or error. SEP-2663 describes the accepted design only, so the current MCP specification decides later details.